A systems administrator prefers writing configuration by hand. He wants one check on one shell command and needs to know the minimum set of settings to type and where the warning text goes.

In the hookify plugin from Anthropic's claude-plugins-official repository, a simple single-pattern rule has five frontmatter fields, the YAML settings between the `---` lines: `name`, `enabled`, `event`, `pattern` and `action`. The markdown message to display comes after them. He saves this as `.claude/hookify.dangerous-rm.local.md`:

```markdown
---
name: block-dangerous-rm
enabled: true
event: bash
pattern: rm\s+-rf
action: block
---

⚠️ **Dangerous rm command detected!**

This command could delete important files. Please:
- Verify the path is correct
- Consider using a safer approach
- Make sure you have backups
```

Here `event: bash` watches Bash tool commands, the regex `rm\s+-rf` matches `rm -rf`, and `action: block` prevents the command from executing.